Dmitri, a front-end developer, has a landing page mockup open beside his coding session. He notices that Claude closed three of his comment threads with no prompt, then stopped to ask permission before answering a fourth. Design and Slides in Claude Desktop on third-party (3P) treat resolving and replying differently.

Claude can mark the comment threads that it sees on a design or deck as resolved without asking the user. Replies depend on where Claude is working. In a chat, a task, or a scheduled run in the Claude tab, Claude can reply without asking. In a Code session, it asks before it replies, which explains the prompt that Dmitri saw.

Design and Slides work in Code sessions in Claude Desktop 20.3155.0 or later, when the session runs on the user's computer.